**`stop_reason` is `"tool_use"`, but the advice never arrived**

*I believed a pending advisor call always meant `pause_turn`. This response has my file-search tool call plus an advisor `server_tool_use` block with no result. When does the advisor actually run?*

It runs at the start of your next request. With Claude's advisor tool (beta, header `advisor-tool-2026-03-01`), `pause_turn` is only one way a call can be left pending. If the executor, the model doing the task, also calls one of your client tools in the same turn, the response ends with `stop_reason: "tool_use"` while the advisor call waits.

Handle it like any client tool call: run your tool and send the `tool_result` blocks as usual. Keep the advisor tool in `tools` on that request, since it must be included whenever a call is pending.